`max-tokens-3-5-sonnet-2024-07-15` was the Claude API beta header value that enabled outputs of up to 8,192 tokens from Claude Sonnet 3.5. It launched on July 15, 2024 and was sent like this:

```
anthropic-beta: max-tokens-3-5-sonnet-2024-07-15
```

The header stopped being required on August 19, 2024, when 8,192-token outputs on Claude Sonnet 3.5 left beta.